**My settings list a Claude Code plugin under `enabledPlugins`, but I can't use it. Where do I even start looking?**

An `enabledPlugins` entry is only the first of three stages a Claude Code plugin goes through. First, a settings file declares it. Second, Claude Code fetches it to disk under `~/.claude/plugins/`, where both the fetched files and the records of them live. Third, the running session loads it, which happens at startup or at a reload. When a plugin behaves differently from what a settings file suggests, work out which stage it got to. It may be declared but not yet fetched, or fetched but absent from the plugin set your current session loaded.